Cloud KMS key versions, the key itself and the key's grant to Cloud Storage all keep objects readable in a Google Cloud bucket used for Enterprise Frontier Safeguards (beta) customer-owned storage. Disable or destroy the key or its versions, or take away that grant, and the stored objects become unreadable. Pointing the bucket at a different default key is also not allowed.